A driver asks an insurer's chatbot about electric vehicle coverage, follows up on unusual needs, requests a quote, answers a series of questions and then asks about the result. Support chats can grow long and pass through many steps in this way, and the most complex ones call for deep reasoning across the whole conversation. On Claude Platform, the model suited to even those demanding scenarios is Claude Opus 5.6.